No error appeared, yet an inventory of local Claude sessions at a medical-device firmware team came out short. The job fetched a few pages each night for a week, reusing the previous night's saved token, and every call succeeded.

Success is misleading here. The Compliance API's local session list still accepts an older `page` token, the value returned earlier as `next_page`. It re-evaluates that token against the current retention boundary, however, and the result can skip sessions. The behavior differs from the local session messages endpoint, where tokens expire 24 hours after the first page.

The remedy is scheduling. A walk, meaning one pass through all the pages, should be completed within 24 hours on the local session list. The developer changes the job to run the whole list in one sitting, stopping when `next_page` is `null`.